The in-app helper for a smart thermostat makes two calls to Claude per question. One answers from the setup guides, and a second reshapes that answer so the app can display the article name separately from the text.

A single prompt can do both jobs. Retrieval grounding, which means having Claude answer from a fixed information set, combines with format specification, which means defining the exact output structure. Anthropic's IT support example places this directly after the knowledge base entries:

```text
When helping users, always check the knowledge base first. Respond in this format:

<response>
  <kb_entry>Knowledge base entry used</kb_entry>
  <answer>Your response</answer>
</response>
```

`<kb_entry>` holds the entry that Claude used, and `<answer>` holds the reply. With the thermostat guides in a `<kb>` block above these lines, answers come from a consistent place and arrive in a consistent shape. For JSON that follows a schema, use structured outputs instead, unless a schema is too rigid.